**Can I narrow the External Storage list to a few specific user profiles? I'm using the Claude API and have about fifteen `uprof_` IDs to check.**

You can filter, but not with all fifteen in one call. The List External Storage endpoint (`GET /v1/organizations/external_storage`, in beta) has an optional query parameter named `user_profile_ids[]`, an array of strings. When you supply it, the response contains only External Storage bound to one of the user profile IDs that you listed, which have the form `uprof_...`.

The parameter accepts at most 10 entries, and repeats count toward that limit: an ID sent twice uses two of the ten slots. For fifteen IDs, remove any duplicates and split them across two requests.